A junior engineer has been handed a large STAAD.Pro model and a tedious to-do list: set up the load cases, apply the same property settings over and over, then pull numbers out for a report. He would like help with the slow parts.

Those three jobs are the examples Bentley Systems gives for the OpenSTAAD MCP Server, its plugin in the Claude marketplace. The server is a connector that enables Claude to interact with a user's STAAD.Pro models. Bentley lists the time-consuming tasks it can take on as "load cases definition, data extraction, repetitive property setting and more."

In practice, he adds the plugin to Claude from its listing, keeps STAAD.Pro installed locally and running, and asks Claude to define the load cases, set the repeated properties or extract the data from his model.